Telling a user why a subagent is retrying takes wording that the app writes itself. The TypeScript Agent SDK supplies only a token to choose that wording by: `rate_limit`, `overloaded`, `authentication_failed`, `server_error`, `cloud_credential_error` or `unknown`. Because the list may grow in later releases, an unfamiliar token should get the `unknown` treatment. The token is the `error_category` string inside `subagent_retry` on `tool_progress` messages, which needs Agent SDK v0.3.214 or later.

```typescript
const labels: Record<string, string> = {
  rate_limit: "Rate limit reached",
  overloaded: "API overloaded",
  authentication_failed: "Authentication failed",
  server_error: "Server error",
  cloud_credential_error: "Cloud credential problem",
  unknown: "API error",
};

if (message.type === "tool_progress" && message.subagent_retry) {
  const category = message.subagent_retry.error_category;
  console.log(labels[category] ?? labels.unknown);
}
```